# Pairing session: a group sync built on the Compliance API

*Two engineers are reading the log of a job that mirrors roles and groups from the Compliance API.*

**Ines:** Here's a 404, type `not_found_error`, message `Group not found.` It doesn't say which group.

**Tomas:** Group and role messages are generic. Only the organization message names its `org_uuid`, so we should log the path ID ourselves.

**Ines:** That `group_id` came from the API a few weeks ago.

**Tomas:** Someone could have deleted the group since, and roles can go the same way. An organization can also be unlinked from the parent tree. The 404 covers an ID that doesn't exist and one that no longer sits in a tree our key can read.

**Ines:** How do we confirm it?

**Tomas:** See whether the group list endpoint still returns the ID, and reconcile against recent group activities in the Activity Feed. The same method applies to roles and organizations.

**Ines:** Further down, a list call got a 429 and the job saved a new cursor anyway.

**Tomas:** That's a bug. The refused call returned no data, so the cursor from the last good page is still correct. Keep it, wait for `retry-after`, and ask for the same page again.

**Ines:** Could we avoid the 429 altogether?

**Tomas:** We can throttle ahead of it. Authenticated responses include `anthropic-ratelimit-requests-remaining` for what's left in the current window, `anthropic-ratelimit-requests-limit` for the per-minute total, and `anthropic-ratelimit-requests-reset`, an RFC 3339 timestamp. For our calls they describe the shared budget. Security posture and the remote session list with `order_by=updated_at` can show their own limit instead, but this job calls neither.